"Pull request to production" is the capability of Cosmos by Harness that covers the step after code review. As the Claude Marketplace listing describes it, a pull request that has been reviewed is ready for Harness agents to test, secure and deploy. Those agents act under the policies, checks and approvals that the customer already has in place.